One badly written entry in a project's `.mcp.json` doesn't stop Claude Code from loading the remaining MCP (Model Context Protocol) servers, because only that entry is skipped. To learn which field is at fault, look for the parse warning, which identifies it by name. You see that warning by running this command in your shell:

```bash
claude mcp list
```